**Ctrl+Esc in VS Code on macOS**

Ctrl+Esc is a keyboard shortcut that focuses Claude in VS Code on macOS. Claude Code 2.1.359, released on January 5, 2027, added it. The reason given was a conflict with the operating system: recent versions of macOS take Cmd+Esc for Game Overlay. The addition was listed for Claude Code in VS Code and for macOS.